The Files pane in Claude Desktop's Code tab began opening HTML files as a preview in v19.56994.1 (2026-12-22), in third-party (3P) deployments. The preview runs the file's scripts, and users can turn it off in the pane's menu. Admins have two settings: `disableRemotePreviewScripts` keeps the scripts off for SSH and WSL files, and `disableNonessentialServices` turns off previews of local files.